**Turning spreadsheet numbers into a chart inside Claude**

Someone who wants to plot a budget or tracker without leaving Claude has bar, line, and pie charts to choose from, and the choice doesn't end there, because Claude can generate a wide range of other chart types. A person with edit access selects the data, chooses "Insert chart," describes the chart they want, and selects "Make this chart." Work that Claude does this way counts toward usage limits. These charts are part of Claude Sheets, Claude's built-in spreadsheet, a beta for Pro, Max, Ultra, Team, and Enterprise plans.